**I never set effort in my Claude API requests. Do all the models fall back to the same value?**

No, the default of the effort parameter depends on the model. On the Claude API, Claude Opus 5 and Claude Fable 5.2 default to `high`. Claude Opus 5.6, Claude Sonnet 5.6 and Claude Haiku 5.5 default to `medium`. Effort is what steers adaptive thinking, the mode in which the model decides how much to think. If you leave it unset and swap Claude Opus 5 for Claude Opus 5.6, your requests move from `high` to `medium` with no other edit. One exception to know: a Claude model with no listed default effort doesn't support the parameter at all.